An agent built on Claude Sonnet 5 that wants to swap tools mid-run, add a system message later in the conversation, or scope one to a turn with `clear_at` needs a different model, because Sonnet 5 supports none of these. Within the Sonnet line, Sonnet 5.5 and Sonnet 5.6 support all three. So do Haiku 5.5, four Opus models (4.8, 5, 5.5, 5.6), three Fable models (5, 5.1, 5.2) and three Mythos models (5, 5.1, 5.2), subject to platform limits and to the beta status of tool changes and `clear_at`.